**Q: Our error handler logged `contract_spend_limit_reached` on a message request and I'd never seen it before. Which Anthropic TypeScript SDK version knows about it, and what else billing-related came with it?**

Version 1.10.0 of the Anthropic TypeScript SDK, released on 2026-11-17, added the `contract_spend_limit_reached` error code to messages. It also added the `user_profile_billing_not_authorized` error code and error codes for linked billing refusals, so it makes sense to update your handler for all of them at once.

On the request side, 1.10.0 added support for the `billing_policy` request parameter. That support was released as beta.